Deleting a transcript is what ends its storage in Claude Managed Agents (beta). A session there is a stateful resource, and its transcript persists for as long as you leave it in place. The data-retention status that goes with this behavior is "not eligible" for zero data retention, abbreviated ZDR. Self-hosted Managed Agents under Legacy ZDR is the only case excepted from that status.